"Once we register the URL, we'll hear about everyone who's already banned, right?" The question comes from the trust lead at a poetry workshop app that has had users on the Claude API for a year.

The answer is no. In organization webhooks, a Claude API beta, `user_profile.enforcement_action_opened` is triggered when Anthropic opens an enforcement action, meaning a restriction or a ban, on a user profile. It isn't sent retroactively. An action that opened before Anthropic turned on event delivery for the organization, or before the endpoint was registered, produces no event. Delivery of this event also isn't live, so Anthropic doesn't send it at present.

Older actions remain visible on the profiles themselves, in the `enforcement_actions` list. The app can find them by listing its profiles with `enforcement_status[]=restricted` and `enforcement_status[]=banned`, requesting pages until `next_page` is `null`.